While tidying a project, Chen, an intern at a property management firm, overwrote the configuration file of the team's MCP server on Cloudflare Workers. He needs to know what the original settings looked like so that he can restore them.

The `build-mcp-server` skill in Anthropic's mcp-server-dev plugin shows the `wrangler.jsonc` that the `remote-mcp-authless` template ships:

```jsonc
{
  "name": "my-mcp-server",
  "main": "src/index.ts",
  "compatibility_date": "2025-03-10",
  "compatibility_flags": ["nodejs_compat"],
  "migrations": [{ "new_sqlite_classes": ["MyMCP"], "tag": "v1" }],
  "durable_objects": {
    "bindings": [{ "class_name": "MyMCP", "name": "MCP_OBJECT" }]
  }
}
```

The entry point, `main`, is `src/index.ts`. The compatibility date is `2025-03-10`, and the only compatibility flag is `nodejs_compat`. One migration, tagged `v1`, lists `MyMCP` under `new_sqlite_classes`. One Durable Object binding attaches the class `MyMCP` under the name `MCP_OBJECT`; Cloudflare's `McpAgent` wrapper uses Durable Objects for session state.